The finance officer of a regional roads agency keeps seeing the same line in project budgets: an economic study of each road, running to weeks of work and a five-figure dollar bill. He asks a colleague whether anyone has found a faster and cheaper way to get from footage of a road to a finished assessment.

His colleague points him to TARA, an AI road appraisal tool that a transport engineer in Kampala built with Claude Code. The description of the engineer's Code with Claude session says road appraisal takes weeks and costs tens of thousands of dollars, while TARA goes from dashcam footage to a complete economic appraisal in 5 minutes for $6. Those figures are the session description's own claim about the tool.